A junior associate at a wealth management firm is handed a household's review document and asked whether the proposed changes start in the retirement accounts. He needs to know where to look.

In Claude for Financial Advisors, an Anthropic plugin of workflows for Claude Cowork, the portfolio-rebalance-review skill's drift-analysis template puts this in the section headed "Draft Rebalance Plan". That section holds the plan table and its totals, taken from Step 4 of the skill. Beneath them sits one labelled line:

```
**Tax-advantaged accounts first:** [yes | the household has none]
```

The line has two possible values. It reads "yes", or it reads "the household has none" when the household holds no tax-advantaged accounts. The associate will find the section only on a full rebalance prep, because an analysis-only pass leaves it out.